**Our Ruby code for Claude Managed Agents calls `Anthropic::Client.new` with nothing in the parentheses, and it authenticates fine. Where is it getting credentials, and is there a catch?**

The Anthropic Ruby SDK resolves them from the environment. An argument-free client can use any of these three:

- the `ANTHROPIC_API_KEY` environment variable
- the `ANTHROPIC_AUTH_TOKEN` environment variable
- a profile from signing in with the CLI command `ant auth login`

```ruby
require "anthropic"

client = Anthropic::Client.new
```

The catch concerns the third option. Through at least version 2.22.0 of the `anthropic` gem, the client never renews an `ant auth login` sign-in. If your process depends on that profile, don't count on the Ruby client to refresh it for you.